Microsoft Foundry, Amazon Bedrock, Amazon Bedrock (bedrock-runtime), Claude Platform on AWS, the Claude API, and both the Anthropic managed and Google managed variants of Claude Models on Google Cloud share something: an agent in which Claude reasons between its tool calls is stable on each of them. The capability qualifies for zero data retention (ZDR) as well, although Covered Models are subject to restrictions. It is the subject of Anthropic's inventory agent tutorial and is known as thinking across tool calls.